After a weekend of coding, Darnell has a working prototype that spreads Model Context Protocol (MCP) traffic across several servers, and he has drafted a full design he wants standardized. His plan is to send the finished design straight to the people responsible.

Load distribution is in scope for the MCP Transports Working Group, which evolves MCP transport bindings, but the group follows a problem-first workflow. Work starts with a core problem statement, created in the group's GitHub repository, `modelcontextprotocol/transports-wg`. The purpose of that statement is to align the group on the problem and its requirements; defining a solution is the next step, done with other interested participants. Darnell therefore sets the design aside for now and first writes up what goes wrong at scale and what any fix must achieve.